Several checks fail at once when a developer on a vinyl-record catalog assistant tests the connection between the Claude Console and his new S3 bucket, and he assumes that each needs its own fix.

In customer-owned storage for Enterprise Frontier Safeguards (EFS, in beta), **Test setup** can show several failed checks for one problem. The first message begins "Anthropic could not assume the verify role", and the others say that a role "must have the setup template's trust policy". This pattern can appear even when the bucket and roles were created exactly as described. Begin with the names of your IAM roles, noting whether they are fixed names such as `anthropic-efs-ingest`.

A message that Anthropic couldn't run the test is something else. Try again in a few minutes, and tell your Anthropic account team if it keeps appearing.